Having Claude work as a teammate inside a Slack channel, while humans keep approval over each action, is the arrangement that Anthropic calls Claude Tag. Anthropic's own wording is "Claude in Slack as a teammate, with people approving every action." One example appears in the incident scenario for the "Claude Tag on-call" webinar, where Claude drafts a pull request and a person is the one who merges it.